Dozens of tasks running in parallel while a whole team collaborates on the output is how Anthropic described one customer's use of Claude Managed Agents. In that setup, teams hand work to Claude without leaving their workspace: engineers ship code, and knowledge workers produce websites and presentations. The customer is Notion, and when Anthropic published the description on April 8, 2026, the feature was available in private alpha inside Notion Custom Agents.